When an Azure workload presents a Microsoft Entra token to the Claude API and gets back a `401` with `authentication_error` and the message `Authentication failed`, the response itself is opaque about the cause. Debugging this Workload Identity Federation failure takes two steps: look up the deny reason, then decode the token Entra issued and check the claims inside it. The deny reason is found in the Claude Console at `platform.claude.com/keys/workload-identity?tab=history`, the authentication history page.